Whether past fixes worked, which competitors were cited instead, and how a site stands on AI citations and brand mentions are the subjects of a report issued weekly by Atlan's plugin "AEO Skills: AI Visibility Audit and Reports". Users of this Claude marketplace plugin who ask about AI share of voice are served by the same skill, `weekly-ai-visibility-report`.